A purchasing officer opens a supplier agreement that came back with tracked edits and finds whole sentences struck out and retyped, although only a word or two differs. He has to compare them letter by letter and asks how the markup should have been done.

The docx skill in Anthropic's claude-agent-sdk-demos repository sets a principle for this called "Minimal, Precise Edits". When implementing tracked changes, Claude is told to mark only the text that actually changes. The skill's reason is that repeating unchanged text makes edits harder to review and appears unprofessional. Each replacement is broken into four parts:

```
[unchanged text] + [deletion] + [insertion] + [unchanged text]
```

In the skill's example, changing "The term is 30 days." to "The term is 60 days." leaves "The term is " and " days." unmarked, deleting only "30" and inserting "60".